Setup token installs of a Claude Enterprise MCP tunnel use a certificate authority (CA) that setup created. That CA's expiry date is listed on the tunnel's page in claude.ai, and you replace the CA before the date arrives. The server certificate is tracked elsewhere: its expiry date is in your install, and your task there is to check that renewal runs. The page's warning never covers the server certificate.